Placing a beta session event under a span you named yourself takes one `with` block in Python. Below, a `user.message` event asking for a summary of open issues is sent to an already created `session` through the Anthropic SDK `client`. Since the send happens inside the block, its SDK span and the Claude API span beneath it nest under `summarize_issues`. The OpenTelemetry calls involved are `trace.get_tracer` and `tracer.start_as_current_span`.

```python
from opentelemetry import trace

tracer = trace.get_tracer("my-service")
events = [{"type": "user.message", "content": [{"type": "text", "text": "Summarize the open issues"}]}]

with tracer.start_as_current_span("summarize_issues"):
    client.beta.sessions.events.send(session.id, events=events)
```